**`because it's from a known malware source` in Claude Code**

The phrase `because it's from a known malware source` is part of a message that Claude Code can show for a skill, a plugin, or a folder. The message carries its own fix. Read the complete text that Claude Code printed around this phrase and follow the instructions that it gives for the skill, plugin, or folder concerned.